**Which part of the output needs a fixed shape?**

Before replacing a forced tool call on a model that rejects forcing, such as Claude Sonnet 5.5, identify what has to be predictable. If it is the arguments that Claude passes to a tool, which must conform to the tool's `input_schema`, the feature is strict tool use, enabled with `strict: true` in the definition. If it is the response itself, which must arrive as JSON of a set shape, the feature is structured outputs. In both cases the Messages API `tool_choice` parameter remains `auto`.